The team behind a warehouse inventory assistant wants to see how one run goes on a different model. Their habit so far has been to publish a new version of the agent, run the test, and then change it back, which clutters the version history.

Claude Managed Agents (beta) has a form made for this: an `agent` object with `type: "agent_with_overrides"`, passed when the session is created. A session is one instance of an agent inside an environment, and this form changes parts of the agent's configuration for that session alone. Trying another model or granting one extra tool needs no new agent version. In Python:

```python
trial = client.beta.sessions.create(
    agent={
        "type": "agent_with_overrides",
        "id": agent.id,
        "model": {"id": "claude-sonnet-5-6"},
    },
    environment_id=environment.id,
)
```

To grant an extra tool, the team would override `tools` instead, listing the new tool together with every existing tool the session should keep.